**Q: I'm writing types for the Claude API's list of spend limit increase requests. Is the body a bare array, or is it wrapped?**

It's wrapped in an object with two top-level fields. `GET /v1/organizations/spend_limit_increase_requests` returns `data`, an array of `SpendLimitIncreaseRequest` objects, and `next_page`, which is either a string or null. A trimmed illustration:

```json
{
  "data": [
    {
      "id": "id",
      "status": "approved",
      "type": "spend_limit_increase_request"
    }
  ],
  "next_page": "next_page"
}
```

Declare `next_page` as nullable in your types. When it holds a string, that string is the opaque cursor you send in the `page` query parameter to continue listing. The requests in `data` are ordered most recent first.